**Q: We have a long list of subagents to work through. Am I right that the single-agent-loop skill can carry on without asking me each time, as long as results look clean?**

Yes, if you ask for it. With a long worklist, Anthropic's single-agent-loop skill (anthropics/single-agent-loop-kit) lets the person tell Claude to keep going while results are clean. A change that holds, with no task worse in any rep (repeat run) and no route changed on a task the change should not touch, gets its check-in written to `PLAN.md` and counts as the person's keep.

Claude stops and checks in as usual the moment a task gets worse, a route moves on a task the change should not touch, a check is skipped, or a run errors. It never offers this mode before the first change has had a full check-in.